An architecture firm's internal wiki has a question box. Behind it, a retrieval step pulls the best-matching passages, pastes them into the prompt with numbers, and asks `claude-opus-5-6` to write "[3]" after each claim. A regular expression then tries to turn those markers into links.

This setup is a RAG (retrieval-augmented generation) pipeline, and the Claude API has a feature made for it: search results. Passages that the firm's own pipeline retrieves are passed as first-class content blocks, and those blocks have citation support built in. The retrieval step remains in the firm's code. What changes is the handoff: results go to Claude as search result content blocks instead of numbered text in a prompt, and built-in citations take the place of the bracket convention and the regular expression.